**The zero-delay retry loop**

A zero-delay retry loop resends a failed Claude API request immediately, with no wait between attempts. In an eval runner (the code that sends test cases to the model and collects results), this pattern is worse than leaving transient errors unretried. It multiplies cost invisibly, and it can turn one 429 error into a torn-down batch. A sound runner replaces it with backoff that includes jitter and a cap on the number of attempts.